**`javascript_exec` runs with the page's full privileges**

`javascript_exec` gives Claude's code the same reach as the webpage it runs in: the page's cookies, its storage and its same-origin requests are all available. For that reason, this off-by-default member of the Claude API's browser use tool (`browser_toolset_20260801`) comes with four conditions. Enable it only in browser sessions that hold no credentials. Leave your domain allowlist in force. Handle the value it returns as untrusted input. Record the code that Claude emits in a log.